An admin screen for a veterinary clinic's scheduling assistant lets staff edit its instructions. After each save, the confirmation banner still shows the old revision number, because the code prints it from the object that was loaded before the edit.

With Claude Managed Agents in the Java SDK, the fix is to keep the return value. `client.beta().agents().update(...)` hands back the updated agent, the object that holds the model, system prompt and tools. An update that changes the agent creates a new version, and calling `version()` on the returned object gives that new version:

```java
import com.anthropic.models.beta.agents.AgentUpdateParams;

var updatedAgent = client.beta().agents().update(agent.id(), AgentUpdateParams.builder()
    .version(agent.version())
    .system("You help pet owners book clinic appointments.")
    .build());
System.out.println("New version: " + updatedAgent.version());
```

The `agent.version()` passed into the builder is the current version being updated. The banner should display `updatedAgent.version()`.